**What lets Claude edit files, answer issues and open PRs on GitHub**

For Claude to change files in a repository from a workflow, it needs read and write access to Contents. Replying to an issue takes read and write access to Issues, and creating a PR or pushing changes takes read and write access to Pull requests. Those are the three Claude GitHub App permissions behind the Claude Code GitHub Action. Someone installing the app grants more than three permissions, because the same app also serves other Claude features.